**Do I have to script `git clone` myself?**

*Coming from CI pipelines, I assumed step one for my Claude Managed Agents job would be telling the agent to clone our repo with a token. Is there a built-in way in the Python SDK?*

There is. Pass the repository as a session resource, and it is cloned into the container during initialization, before the agent starts:

```python
import os

session = client.beta.sessions.create(
    agent=agent.id,
    environment_id=env_id,
    resources=[{
        "type": "github_repository",
        "url": "https://github.com/owner/repo",
        "authorization_token": os.environ["GITHUB_TOKEN"],
        "checkout": {"type": "branch", "name": "main"},
    }],
)
```

`type`, `url` and `authorization_token` (a GitHub Personal Access Token) are required. Omit `checkout` to get the default branch. Without a `mount_path`, the clone lands in `/workspace/<repo-name>`. Mounted repositories are fixed for the session's lifetime, so changing them means creating a new session.